A test harness for a bridge-bidding trainer compares four Claude Opus 4.x models. The developer wants each to reason before answering and hoped that one shared setting would cover them all.

None of the four thinks unless the Messages API request sets `thinking`, and no single type works everywhere. Adaptive thinking, `{"type": "adaptive"}`, lets Claude determine when and how much to think. Legacy manual extended thinking, `{"type": "enabled", "budget_tokens": N}`, sets a token target.

| Model | Thinking it supports |
| --- | --- |
| Claude Opus 4.8 (`claude-opus-4-8`) | Adaptive only |
| Claude Opus 4.7 (`claude-opus-4-7`) | Adaptive only |
| Claude Opus 4.6 (`claude-opus-4-6`) | Adaptive or manual |
| Claude Opus 4.5 (`claude-opus-4-5-20251101`) | Manual only |

The harness can send the adaptive form to 4.8, 4.7, and 4.6, and needs a manual branch for 4.5. Manual thinking sent to 4.7 or 4.8 returns a 400 error. Claude Opus 4.5 is deprecated on Anthropic-operated platforms.